**If a user profile has cyber tier `a`, it gets `b` and `c` as well, right? The letters look like a ranking.**

They are not cumulative. In the Claude API's beta user profiles, `programs.cyber.tiers` holds the tiers of Anthropic's Cyber Verification Program, keyed `a` for Specialized Access, `b` for Red Team Access and `c` for Defense Access. No tier implies another, so read the tier you need. If your code depends on Defense Access, check the `status` under key `c` and infer nothing from `a` or `b`.

Anthropic may add tiers, so your parser should ignore any key it does not recognize. The `programs` object is present when the request sends no user-profiles beta header; `user-profiles-2026-09-04` and earlier headers serve `trust_grants` instead.